The editor of a small online magazine is tired of seeing the same lettering on every draft Claude produces, but she doesn't know which typefaces to ask for. Anthropic's November 12, 2025 article "Improving frontend design through Skills" includes an example typography prompt, `<use_interesting_fonts>`, that bans common defaults and suggests replacements by style:

```
Never use: Inter, Roboto, Open Sans, Lato, default system fonts

Here are some examples of good, impactful choices:
- Code aesthetic: JetBrains Mono, Fira Code, Space Grotesk
- Editorial: Playfair Display, Crimson Pro
- Technical: IBM Plex family, Source Sans 3
- Distinctive: Bricolage Grotesque, Newsreader
```

The prompt gives its reason in its first line: "Typography instantly signals quality." For a magazine, the editorial pair of Playfair Display and Crimson Pro is the relevant row, while a developer tool would draw on the code aesthetic row.